**Q: If I get the KMS key policy wrong on Claude Platform on AWS, I should find out right when I attach the key to the workspace, yes?**

Yes. On Claude Platform on AWS, a customer-managed encryption key (CMEK) is validated against the Workspace at the moment it is attached through `external_key_id`. A key-policy problem is therefore reported as an error on the request that attaches the key. One thing to check ahead of time is the compartment condition: your organization's own key is validated against the Workspace's `compartment_id`, so if the policy uses that condition, add the value before attaching. The Anthropic Terraform provider's `anthropic_beta_workspace` data source exposes both `compartment_id` and `external_key_id` as read-only attributes.